While testing his team's agent host, QA engineer Dele notices two things. The host builds folder addresses like `skill://pdf-processing/templates/`, copying filesystem habits, and it refuses to open any folder that the server's global listing did not mention.

Both habits conflict with SEP-2640, the Model Context Protocol (MCP) Skills Extension (Final, created 2026-04-23), which serves skill directories of agent instructions as MCP resources. Folders there are directory resources, marked with the `mimeType` `inode/directory`, and their URIs are written without a trailing slash. The correct address is `skill://pdf-processing/templates`.

Directory resources also need not appear in `resources/list`; they are addressable whether listed or not. Dele can file two fixes: drop the final slash when building directory URIs, and stop requiring a folder to be in `resources/list` before calling `resources/directory/read` on it. The server must still have declared `directoryRead: true`.